Cleaning leaked XML tags or written-out tool calls from Claude Opus 5 replies depends on whether thinking can be turned back on. If it must remain off, search the prompt for lines forbidding the model to think and delete them, since they raise the chance of `<thinking>` and other internal tags; do likewise for Claude Sonnet 5.5 under `"between_tools"`. If it can come back on, the recommended Claude API setup is a lower effort level paired with adaptive thinking, `{"type": "adaptive"}`.